The CMS Coverage MCP Connector gives the Prior Authorization Review Skill in Anthropic's anthropics/healthcare repository access to LCDs and NCDs, the Medicare coverage policies that the skill draws on. It offers `cms_search_all(...)` and `cms_lcd_details(...)`, used to find applicable LCDs/NCDs, retrieve detailed coverage criteria and check covered codes. During intake the skill runs this search:

```python
cms_search_all(
    search_term="[service description]",
    state="[member_state]",
    max_results=10
)
```